**What exactly makes up a custom tool in the Python Claude Agent SDK once I've made it with `@tool`?**

A tool created with the `@tool` decorator is defined by `SdkMcpTool`, a dataclass for SDK MCP (Model Context Protocol) tools:

```python
@dataclass
class SdkMcpTool(Generic[T]):
    name: str
    description: str
    input_schema: type[T] | dict[str, Any]
    handler: Callable[[T], Awaitable[dict[str, Any]]]
    annotations: ToolAnnotations | None = None
```

The `name` uniquely identifies the tool, and `description` is its human-readable explanation. Input validation uses `input_schema`, which may be a type or a dict. The `handler` is the async function that carries out the tool's work and returns a dict. Only `annotations` is optional, defaulting to `None`. Because `SdkMcpTool` is a dataclass, you read these fields as attributes.